**Q: Can Claude turn my CSV into a chart inside the conversation?**

It can, through a feature called custom visuals. When a diagram, chart or interactive element would explain something better than text, Claude can build one from scratch right in the chat. Upload a CSV file and Claude can render a chart that you can explore. Ask how something works and the answer might come as a flowchart.

Two conditions apply. Custom visuals are in beta, and they are available in Claude on web and desktop only, so use one of those rather than the mobile apps when you want the chart.